Every time Claude Code runs `npm test` in Kwame's web project, his deletion-guard script launches too, reads the command, finds nothing to object to, and exits. He'd like it to start only when something is actually being removed.

Claude Code hook handlers accept an optional `if` field for this. His `PreToolUse` group's matcher, `"Bash"`, selects calls by tool name; `if` narrows within that group:

```json
{
  "type": "command",
  "if": "Bash(rm *)",
  "command": "${CLAUDE_PROJECT_DIR}/.claude/hooks/block-rm.sh",
  "args": []
}
```

Now the handler spawns only for Bash subcommands that match `rm *`. For `npm test` the condition fails, the script is never started, and Kwame avoids the overhead of spawning a process. Leaving `if` out has the opposite effect: each handler in the matched group runs.